**Q: If I have Adspirer Search Ads build a campaign after studying my rivals, it goes live immediately and picks the competitors on its own, right?**

Neither part is right. Two separate skills in the Adspirer Search Ads plugin for Claude are involved. The `adspirer-search-campaigns` skill plans Google Ads or Microsoft Advertising campaigns from research, and the campaigns it creates are user-approved and paused, so they do not start running on creation. Competitor work falls to `adspirer-search-competitors`, which researches public competitor ads and messaging for domains that the user supplies. You name the rival domains yourself, and what the skill examines is their public advertising and messaging.